A statement captured from an AI Overview or from AI Mode may or may not be supported by the evidence it links to, and a citation differs from a mention, an omission or an inaccurate attribution. Auditing that support while keeping those four cases apart is the listed purpose of `aio-attribution-verification`, an Agent Skill in the Automations.app AEO & AI Overview Optimizer plugin for Claude.